When translation quality is a product's entire value proposition, quality is what decides the choice of model, even at a higher price. That was the reasoning of Anatole Rozan, who described Claude as "overall more expensive than some alternatives, but we haven't found anything better to this day." Rozan is a co-founder of Reversia, the e-commerce translation platform that, at the time of Anthropic's case study, translated Shopify stores mainly with Claude Sonnet 4.6.